Issue reference links in Claude Code have a limit based on reply length. When a reply from Claude is longer than about 1,000 lines or 100,000 characters, every issue reference in it stays plain text. That includes references in the `owner/repo#123` form, which Claude Code would otherwise make clickable in a terminal that supports hyperlinks. The limits are approximate.